**Q: To save time, can I grab the media stream right after `client.init(...)` in the Zoom Video SDK and join the session afterwards?**

That order is wrong according to the Zoom plugin's Video SDK forum-questions reference, found in Anthropic's knowledge-work-plugins repository. It marks `client.getMediaStream()` as "only after join", so the call has to follow `await client.join(...)`. Once you have the stream, `startVideo()` and `startAudio()` are called on it:

```js
await client.join(...)
stream = client.getMediaStream()
await stream.startVideo()
await stream.startAudio()
```

Before the join, the reference's required order has `client = ZoomVideo.createClient()` and then `await client.init(...)`. Calling these APIs out of order is a very common bug, the reference says.